**Q: What would I lose by having only the lite builder when tuning my Claude app with `/claude-api hillclimb`?**

Mostly the visual depth. The claude-api skill's full viewer, `build-report.mjs`, writes a self-contained `report.html` into the flow directory (`.claude/hillclimb/<flow>/`). That page holds an exec-summary table, trend charts, a side-by-side transcript comparison and the diff for each round.

The lite builder, `build-report-lite.mjs`, produces a summary table plus per-case rows. Those rows show the primary metric for each round and link out to each trace file. You can still see how a case scored from round to round and open its transcript, but the charts, the side-by-side view and the on-page diffs come from the full viewer.